**Q: I was poking around the output of `anthropic_beta_workspaces` and found `transcripts_storage`, which apparently covers "cases" too. What does it tell me, and what is a case?**

In the Anthropic Terraform provider's `anthropic_beta_workspaces` data source, `items.inference_data_privacy.transcripts_storage` shows where copies of two things go: the Workspace's transcripts and its cases. Cases are Anthropic's safety findings about those transcripts. The attribute is read-only, and its nested attributes are `external`, `internal` and `none`. A recent change may not have taken effect yet. `transcripts_storage` has a value only if the corresponding feature is enabled, and Terraform reads the parent attribute, `inference_data_privacy`, only when `efs-2026-10-01` is in `betas`.